Reading RFC 9207 closely, Sofia made her Model Context Protocol (MCP) client throw away any login response in which a server names itself without having announced that it would. One provider's logins now fail.

MCP proposal SEP-2468 (created 2026-03-25, Final) specifies different handling. RFC 9207 §2.4 says clients SHOULD discard responses carrying the issuer (`iss`) parameter from servers that do not set `authorization_response_iss_parameter_supported`, but it leaves the decision to local policy. For MCP, the proposal chooses comparison.

Sofia's client should check the received `iss` against the expected issuer even when the metadata flag is not set. An exact match is accepted. A mismatch is rejected unconditionally, whether or not the server advertised support. Because the proposal omits changes made after finalization, she should verify the rule in the current MCP specification.